Claude Tag Bundles gained support in Anthropic's `ant` CLI in stages during December 2026. Version 2.18.0, released on 2026-12-09, added the repositories and plugins endpoints for bundles. Version 2.20.0 followed on 2026-12-14 with read-only repositories. On 2026-12-22, version 2.24.0 added credentials and domains, along with support for creating and renaming Claude Tag Bundles.